Numbers measured on Claude Opus 4.6 or an earlier Opus model can't be trusted for budgeting on Claude Fable 5.2. Identical text may consume more tokens, and images come with higher resolution and a higher token cost. An agent that sends screenshots, for instance, has to budget for that cost and update its coordinate-rescaling code. After recounting prompts, review any compaction triggers and the output limit, which is `max_tokens` in the Messages API, `MaxTokens` in C# and Go, and `maxTokens` in Java and PHP.